**Q: What does a realistic prompt for the CrowdStrike Falcon Fusion plugin look like? I'm not sure how much detail to give.**

The example prompt in the plugin's Claude marketplace listing spells out the trigger and each step. It opens with "Generate a Falcon Fusion workflow that will trigger from a Falcon Next-Gen SIEM detection." The workflow should then hydrate the detection with an event query, meaning it gets the detection's full details. If a user, host, domain, URL, file indicator or IP indicator is found, each is enriched in parallel through HTTP calls to VirusTotal or DomainTools. The prompt closes by asking for an LLM completion action that summarizes the enrichment across all the threat intelligence providers, followed by an email formatted in HTML.